Commit `3744400` in Anthropic's archived riv2025-long-horizon-coding-agent-demo repository was a prompt update that enforced a CDK-first deployment flow, in which the agent's AWS CDK infrastructure is deployed before full backend handlers are written. It changed the prompts in three files: `prompts/system_prompt.txt`, `prompts/canopy/system_prompt.txt` and `claude_code.py`. The commit also added `--region us-east-1` to all SSM commands, a flag that had been missing before.